**Where Claude Agent SDK research agents excel**

Research agents built with the Claude Agent SDK do best under two conditions. The information needed is not self-contained, meaning that the question alone does not hold the answer and the agent must consult external systems such as search engines, databases or APIs. In addition, the optimal workflow emerges during exploration and cannot be fixed in advance. Competitive analysis, technical troubleshooting, literature reviews and investigative journalism all fit this pattern.